**Warnings and recovery steps in the recovery-guidance template**

The recovery-guidance template in the documentation-patterns reference of the command-development skill, part of Anthropic's plugin-dev plugin, tells the user of a Claude Code slash command what a failed operation may leave behind. It warns that changes may be partially applied, that the system may be in an inconsistent state and that manual intervention may be needed. Five numbered steps follow, with rollback performed only if needed.

```markdown
  RECOVERY STEPS:
  1. Check operation logs: cat /tmp/operation.log
  2. Verify system state: /check-state
  3. If needed, rollback: /rollback-operation
  4. Fix underlying issue
  5. Retry operation: /retry-operation
```